**Q: What Claude Tag gave me is missing a lot. How do I figure out whose fault it was and fix it?**

When the work is incomplete, ask Claude Tag which sources or channels it searched. It may have been blocked from some of the sources you wanted it to use, or it may have stopped the task early.

If the real problem is that your request wasn't clear, reply in the thread with a rewritten version. Cover four things in it: what you want, the form it should take, what to prioritize, and where to look. For example: "I want all open issues as a table, most urgent first, drawn from the attached file and this channel."